**Anatomy of a `user.message` request body (Claude Managed Agents, cURL)**

`user.message` is the event type that carries a user's text into a Claude Managed Agents session. Managed Agents is in beta, so raw HTTP calls include the `managed-agents-2026-04-01` beta header. The event is one object inside an `events` array, and its `content` field is an array of blocks, here a single `text` block. The request is a `POST` to the session's events path, with the session's ID in place of `$SESSION_ID`.

```bash
curl -X POST https://api.anthropic.com/v1/sessions/$SESSION_ID/events \
  -H "Content-Type: application/json" \
  -H "x-api-key: $ANTHROPIC_API_KEY" \
  -H "anthropic-version: 2026-10-21" \
  -H "anthropic-beta: managed-agents-2026-04-01" \
  -d '{
    "events": [
      {
        "type": "user.message",
        "content": [{ "type": "text", "text": "Review the auth module for security issues" }]
      }
    ]
  }'
```